A ski resort's IT lead wants a command-line tool for the toolsets that Claude uses in Slack, and has sketched a home-made log so that the team can see later what was changed. First she needs to know which commands are possible.

The Claude Tag API covers most of this, in beta and for Claude Enterprise organizations only. Its toolsets are Bundles, and the Bundle endpoints list, get, update, attach and detach them. In the Python SDK, under `client.beta.organization.claude_tag.bundles`, the matching calls are `list`, `retrieve`, `update`, `targets.create` and `targets.delete`. Reading needs the `read:claude_tag` scope, and changes need `write:claude_tag`. Owners and Claude Tag admins create Bundles in claude.ai and can delete them only there. As for the log, a Bundle change records Claude Tag Activity Feed events, listed in the [events reference](https://platform.claude.com/docs/en/manage-claude/claude-tag-api/activity-feed-events).